Priya, a backend developer at a logistics firm, heard a colleague describe a conference session on choosing between Claude models and wants the handouts. She also wonders whether she can send in a fix if she spots a typo.

The materials are in Anthropic's GitHub repository anthropics/cwc-workshops, in the `rightmodel/` folder. That folder holds the "Picking the Right Model" workshop from the Code with Claude conference, one of several Anthropic-run workshops collected in the repository. The files carry the Apache-2.0 license identifier and a 2026 Anthropic PBC copyright notice. As for her typo fix, the README is explicit: "Workshop materials. Not maintained and not accepting contributions." Priya can read and use the folder under Apache-2.0, but she should not expect updates to it or acceptance of her change.